**Q: Could I label root causes for a stalled Claude app eval straight from the score table, or reuse the analyzer that's been working the earlier rounds?**

A: Neither fits how `/claude-api hillclimb` does it. The labels come from transcripts, and the reader is a fresh analyzer subagent, isolated in the same way as the analyzer used in each normal round. It goes through every remaining train-split failure and reads each transcript far enough to tell which of five buckets applies: artifact gap, grader disagreement, harness/infra, structural, or variance. Several of the telltale signs, such as the model guessing at a fact or a zero-scored case with exhausted retries, live in the transcript and don't show in a score column.